**Approving each edit and command in Claude Code**

Someone who wants Claude Code to stop and ask before changing a file, and again before executing a shell command such as a bash command, needs the permission mode built around explicit approval. That mode is Manual. It differs from Accept edits mode, where file edits and common filesystem commands go ahead without a prompt.